**Hook handler (Claude Code)**

A hook handler is one object in the inner `hooks` array of a Claude Code hook configuration, and it is what runs when the surrounding matcher matches. Its `type` field takes one of five values: `"command"`, `"http"`, `"mcp_tool"`, `"prompt"` or `"agent"`. In the matcher group below, the object with `type` and `command` is the handler.

```json
{
  "matcher": "Edit|Write",
  "hooks": [
    { "type": "command", "command": "/path/to/lint-check.sh" }
  ]
}
```